**Case study: a prototype that used three things Bedrock's docs don't promise**

Tomasz built a travel-booking assistant on the first-party Claude API. It drove a browser on his own machine through the SDK classes that connect browser use and computer use to a developer's browser or desktop. It also changed its tools during a conversation, adding payment tools once a traveler had picked a flight. His operating plan assumed fallback credit.

His manager then asked for a release on Amazon Bedrock with Claude Fable 5.2. Tomasz checked availability before touching the code, because working on the first-party Claude API is no guarantee for Bedrock, Vertex AI, Microsoft Foundry or Claude Platform on AWS.

He found the same result three times. Anthropic's docs did not list Claude Fable 5.2 on Bedrock for the browser and desktop SDK classes, for mid-conversation tool changes, or for fallback credit. A colleague proposed Claude Mythos 5.2 instead, but the docs omit that model on Bedrock for all three items too.

When a feature is unavailable on the target platform, a developer can use the first-party Claude API surface or reach the goal by a different approach. Tomasz wrote up both options:

1. Keep the assistant on the first-party Claude API.
2. Move to Bedrock after reworking it, with no tool changes inside a conversation, no reliance on those SDK classes, and fallback credit struck from the plan.

The manager chose the first option for the launch and scheduled the Bedrock rework as its own project.